While reviewing a long session from a text-adventure game, a developer notices that the trace starts mid-story. The system prompt is missing, and the player's uploaded map shows up as nothing more than a type label.

This is how OpenTelemetry tracing for the Claude API treats oversized content in Full content mode. Each span, or step in a trace, has a content limit, 0.75 MB by default. When content goes past it, the Anthropic SDK or the Claude API shortens it and sets `anthropic.content.truncated` to `true`, so that attribute is the first thing to check.

What gets cut depends on the kind of span. A request span gives up the system prompt and the earliest messages first, which is why the story's opening vanished. A tool span loses blocks from the end of the result. Images and documents are represented by their type only.